**Q: Grepped my tunnel client log and got `relay authenticated` plus one `at capacity`. Harmless noise? Claude Enterprise MCP tunnel, forward proxy just added.**

A: Don't count that as a pass. The verification searches for `at capacity` because a passing result has no such line, so even one means that your output differs from what's expected. The rule is identical for Helm and Docker Compose installs.

The `relay authenticated` lines are still useful: they show that Anthropic accepted the tunnel's connect token, and they should list your route names. They are only one of the two log conditions, though. Troubleshoot the connection for your case, and then test the tunnel with a tool call. The filter that shows both strings is:

```bash
grep -E "relay authenticated|at capacity"
```